# UI specification: an agent editor form for Claude Managed Agents

This internal web form lets teammates define an agent, the persisted and versioned configuration that sessions reference, and submits it through `agents.create()`. Field rules mirror the platform's limits so that mistakes show up while typing.

**Required inputs.** The Save button stays disabled until two fields are filled.

- *Name* maps to `name`, a human-readable string from 1 to 256 characters long.
- *Model* maps to `model`. The basic view sends a bare Claude model ID such as `claude-opus-5-6`. An advanced toggle switches to the object form, which takes `id`, `speed`, `effort` and `inference_geo`.

**Behavior panel (optional).** A large text area maps to `system`, the system prompt that defines how the agent behaves, with a counter that stops at 100K characters. Below it, a picker fills `skills`, which supplies customized best-practices context with progressive disclosure. The picker allows 500 selections.

**Capabilities panel (optional).** One list maps to `tools` and mixes three kinds of entry: the pre-built `agent_toolset_20260401`, MCP tools of type `mcp_toolset`, and custom client-side tools. A single counter tracks all three against 256. A separate list maps to `mcp_servers`, the connections to standardized third-party capabilities such as GitHub or Asana. It is capped at 20 rows and flags a repeated name, because server names must be unique.

**Labels panel (optional).** *Description* maps to `description` and takes 2048 characters. A key-value grid maps to `metadata`. The "add row" control disappears at 16 pairs, key cells accept 64 characters, and value cells accept 512.